Marisol reviews prior authorization requests for a health plan. Each morning she opens a stack of request packets and spends the first part of every case on routine lookups before she can think about the clinical question. She wants an assistant to read the packet and do that first pass, while she still verifies the results herself.

The Prior Auth Review sample skill for Claude, also called the Prior Authorization skill, fits this need. It digests the request packet documentation and performs several initial checks. Those checks are meant to be verified by a human reviewer, so Marisol goes over what the skill reports before relying on it. Because it is a sample skill, she should read its README.md file first and adjust it to her workflow. It can be added in Claude.ai by uploading the skill's ZIP file, or installed in Claude Code.